Expecting a hard stop at 60 seconds, the developer of a bedtime-story speaker creates the client with `new Anthropic({ timeout: 60 * 1000 })`. A streamed story keeps arriving well past the minute mark.

Nothing is broken. In the Anthropic TypeScript SDK (`@anthropic-ai/sdk`), what `timeout` measures depends on the kind of request. For streaming and for file downloads, it limits only the wait for response headers, and a stream that has begun is not ended by it. For a non-streaming request, the Claude API sends headers once the response is complete, so the limit spans all the time Claude spends responding, and it includes reading the response body too. To cut a story short, the developer cancels it, for example by calling `abort()` on the stream returned by `client.messages.stream()`.